**Claude Desktop's Windows policy keys and subkeys**

`HKLM\SOFTWARE\Policies\Claude` and `HKCU\SOFTWARE\Policies\Claude` are the registry keys where Claude Desktop on Windows looks for managed policy. Values must sit directly under one of these keys. Anything nested in a subkey is never read by the app. Some ADMX-based and Policy CSP tooling writes values in that nested form, so confirm where your tool actually places them.